**Q: How should I phrase the description line at the top of SKILL.md?**

Write it in third person. The skill-development skill in Anthropic's plugin-dev plugin for Claude Code says that the description in the YAML frontmatter, the metadata block at the top of a skill's SKILL.md file, must use third person. Its correct example is:

```yaml
description: This skill should be used when the user asks to "create X", "configure Y"...
```

It marks these two forms as incorrect:

```yaml
description: Use this skill when you want to create X...
description: Load this skill when user asks...
```

The rule for the description differs from the rule for the skill's body, which is written in imperative/infinitive form with verb-first instructions.